After a podcast network finishes its season finale, a developer wants to take away the special allowance that one producer was given and put her back on normal terms. He isn't sure what "normal" will turn out to be.

In the Spend Limits API for Claude Enterprise organizations, that special allowance is a per-user override. It is cleared with `DELETE /v1/organizations/spend_limits/{spend_limit_id}`, which needs an Enterprise Admin API key with the `write:spend_limits` scope. The producer then inherits from the hierarchy: her group, seat-tier or organization default.

The case to watch is an organization with no default at any of those levels. There, deleting the override leaves the producer with unlimited spend. Reading her row from `GET /v1/organizations/spend_limits/effective` shows the cap that applies to her, and an `amount` of `null` means unlimited.